**Decision guide: what to ask Claude for while coordinating event speakers**

Choose the request by the problem in front of you.

| Your situation | What to ask Claude for | What it involves |
|---|---|---|
| Details are buried in many emails | A spreadsheet tracker | Claude connects to external tools such as email, handles multiple unstructured documents at once, and extracts data that arrives in varied formats into a file you can use immediately. |
| You want to see the schedule | Calendar events | Google Calendar must be connected. Claude takes details such as speaker name, session title and duration from the tracker and adds events directly to your Google calendar. |
| Many people need a similar message | Draft emails | Claude writes the drafts, for example bio reminders that cite each speaker's session topic and the deadline. Reviewing, personalizing and sending each message remain your job. |

The tracker's layout can follow the people who will use it. The speaker tracker in a Claude Academy example, built from Gmail confirmations, shows one arrangement:

- To check on an individual speaker, there was a **Speaker Directory**, where a green cell meant the bio was submitted and yellow meant it was pending.
- For planning the day, a **Production Overview** counted sessions by time slot using automatic formulas.
- The A/V vendor's needs were covered by a **Technical Production** sheet formatted for them, listing equipment requirements and sessions needing rehearsal.
- For chasing missing items, **Materials Tracking** named the speakers who still owed bios, with their contact information.

Build the tracker before requesting calendar events, because Claude draws the event details from it.